**`clear_at: "next_user_message"` in few-shot and imported history**

`clear_at: "next_user_message"` (Claude Messages API beta, header `mid-conversation-system-clear-at-2026-08-21`) hides a system message once a later user message exists. In history you author, such as few-shot examples or a transcript from another system, a message like this followed by an assistant turn and a user message never renders. Leave `clear_at` unset to render the text on every request, or leave the message out. That choice exists only for self-written history. When resending a conversation with thinking blocks Claude returned, every message must stay exactly as it was, including `clear_at`.